A high school history teacher named Devon follows an older tutorial that says to click a second mode before asking Claude to build a unit plan from his notes. He searches the message box for it and finds nothing, so he assumes the feature was taken away. In fact, Chat and Claude Cowork may be combined for his account. Cowork is the way of working in which Claude takes a described outcome and performs the steps to reach it. When the two are combined, the separate **Chat** and **Cowork** options don't appear. Devon has nothing to select first: he opens any new conversation and describes the unit plan he wants.